PR Steward, the Claude Code feature that pushes fixes to GitHub pull requests, leaves a comment on the pull request when it reaches a spend limit. Two limits make it pause: its own monthly limit, set in the **PR Steward** row of **Organization settings > Usage**, and the Claude organization's usage-credit limit. Once usage credits can pay for the work again, the next push or comment on the pull request gets it going.